# Firm versus best effort: comparing mechanisms in the Modal quickstart

The Modal demo under `managed-agents/self-hosted-sandboxes/modal` in Anthropic's claude-quickstarts repository turns `session.status_run_started` webhooks into Modal Sandboxes, one for each managed-agent session. A work item is a queued unit of session work in the self-hosted environment. Some of the demo's mechanisms are firm, and one is explicitly loose.

| Mechanism | What it does | Standing |
|---|---|---|
| Webhook deduplication | Keys on the event ID in the container's memory, tracking "handled" apart from "in flight" | Best effort |
| Claiming a work item | Takes the item from the queue | Atomic on the server |
| Obtaining a session's Sandbox | Returns the existing one or creates it | Get-or-create |
| Python SDK version | Set to `anthropic>=2.0.0,<3` | Pinned in both images |

Deduplication is loose because of where its records live. They sit in one container's memory, and Modal may hand a retried delivery to a different container that has never seen the event ID.

The demo does not rely on that check. Its README says nothing depends on the deduplication, and it points to the second and third rows of the table as the reason: the claim happens atomically on the server, and the Sandbox lookup for a session is get-or-create.

The last row concerns dependencies, not deliveries. Each of the two images carries the same pin, so both install an `anthropic` release at or above 2.0.0 and below 3.